**A weekly cleanup for the local branch list**

After pull requests are merged and their remote branches are deleted, stale local branches can clutter a repository's branch list. A weekly cleanup is the suggested routine for keeping that list clean, and it takes one slash command:

```bash
/clean_gone
```

According to its documentation, the command only removes branches that were already deleted remotely. The weekly schedule is the "Regular cleanup" tip in the README of Anthropic's Commit Commands Plugin for Claude Code.